**Q: We'd like to route easy turns to one Claude model and hard turns to another inside the same chat. Does the cached prefix carry across?**

It doesn't. Prompt caches on the Claude API are per-model, so each mid-conversation switch loses the cache. The minimum cacheable prefix length is per-model too, which means a short prompt may stop caching, or begin to, after a model change. Re-check it whenever the model changes.

If you want a switch regardless, time it for a moment when the cache breaks anyway: between conversations, or on the first request after a compaction. Don't put it on the request that triggers the compaction. A change to top-level `effort` should follow the same timing, since it should also be treated as starting the cache over.